Header names in a `bearer` credential, the Claude Tag Bundle credential type that adds HTTP headers to Claude's request, are compared without regard to case, and a credential can't repeat one. It also can't set `Connection`, `Content-Length`, `Host`, `Keep-Alive`, `TE`, `Trailer`, `Transfer-Encoding`, `Upgrade`, or any header starting with `Proxy-`. These rules are part of the Claude Tag API (beta, Claude Enterprise organizations only).